**Feasibility note: funding a weekend prototype with Claude plan credits**

*Goal.* A developer wants to prototype a document-sorting agent without adding a payment method to Claude Platform. Some Claude subscriptions include monthly Claude API credits, and four checks show whether they can fund the work.

*Plan.* Eligibility and amount depend on the subscription:

| Plan | Monthly API credit |
| --- | --- |
| Max | $100 USD |
| Ultra | $200 USD |
| Team, including Nonprofit and Scientists | Pooled, up to $500 USD |
| Free, Pro, Enterprise | Not eligible |

The developer bought Ultra through Claude for iOS, which is an eligible way to purchase it.

*Timing.* The subscription started four days ago. New subscribers can claim only after 7 days on an eligible plan, so the claim must wait three more days, and the plan has to be active and in good standing. When the time comes, the developer claims on claude.ai in a web browser.

*Tools.* The plan is to try prompts in the Claude Console playground, then build with either Claude Managed Agents or the Claude Agent SDK. The credits cover all three, along with the Claude API. No payment method is needed on Claude Platform to use them.

*Platform.* An early sketch accessed Claude through a cloud platform. The credits are usable only on the Claude Platform and cover no cloud platform, even when the Claude Console is used with one.

*Finding.* The prototype can run on the $200 USD credit once the waiting period ends, provided its requests go to the Claude Platform.